**Chatty request:** Hey all, I want one Claude agent that edits code in a repo and also uses GitHub's own tools. Do I need two agents for that in Managed Agents? Python, if it matters.

**Answer:** One agent is enough, because its `tools` list can hold both the built-in `agent_toolset_20260401` and an `mcp_toolset` for GitHub:

```python
agent = client.beta.agents.create(
    name="GitHub Agent",
    model="claude-opus-5-6",
    mcp_servers=[{"type": "url", "name": "github",
                  "url": "https://api.githubcopilot.com/mcp/"}],
    tools=[
        {
            "type": "agent_toolset_20260401",
            "default_config": {"enabled": True, "permission_policy": {"type": "auto"}},
            "configs": [
                {"name": "web_fetch", "enabled": False},
                {"name": "web_search", "enabled": False},
            ],
        },
        {"type": "mcp_toolset", "mcp_server_name": "github"},
    ],
)
```

The call returns an agent object. Pass its `agent.id` as `agent` to `client.beta.sessions.create`, which is where the repository, the environment and the vault with the MCP credential are attached.